**Trying out a status line script without launching Claude Code**

*I keep restarting Claude Code every time I tweak my status line script, and it's getting old. Is there a faster way to see what it prints?*

Pipe mock JSON into it from your terminal. Claude Code passes session data to the script as JSON on stdin, so you can imitate that with `echo`:

```bash
echo '{"model":{"display_name":"Opus"},"workspace":{"current_dir":"/home/user/project"},"context_window":{"used_percentage":25},"session_id":"test-session-abc"}' | ./statusline.sh
```

This sample supplies a model display name, a current directory, a context usage of 25 percent and a session ID. Whatever appears on stdout is the text your script would hand to the status bar. Running this test before you configure the script is worthwhile, since a script that exits with a non-zero code or prints nothing leaves the status line blank.